**Q: The federated MCP tunnel deployment wants an "organization ID." Is that our company name in the Console?**

It's a UUID, not a name. You find it on the Organization page of the Claude Console at `platform.claude.com/settings/organization`. An MCP tunnel (research preview on Claude Platform) deployed with programmatic access, the mode built on Workload Identity Federation, needs four identifiers. Two are common to every deployment and appear on the tunnel detail page: the tunnel ID (`tnl_...`) and the tunnel domain. The other two are specific to programmatic access: the organization ID, and the ID of the federation rule you selected (`fdrl_...`), listed on the **Rules** tab of the Workload identity page.